Reading firewall logs at a pottery supply wholesaler, a developer notices that the small service linking Claude to the order database sends something outbound each time it starts, before anyone has asked a question. She wants to know what that first message says.

The service is the tunnel client of a Claude Enterprise MCP tunnel. When it connects, it sends Anthropic the tunnel ID, the names that you gave your routes, and the versions of the tunnel client and the proxy. A route is the path along which the proxy forwards a request to an MCP server, so a route called `docs` is reported by that name. If you deploy with Helm, the client also sends the chart version. The wholesaler runs on Docker Compose, so that Helm-only item doesn't apply to its install.